**Required does not keep hooks running**

An Owner of a Claude Team or Enterprise organization might expect that marking a plugin as Required guarantees its hooks keep running for members. That guarantee does not hold if plugins and skills are turned off for the whole organization. Wherever the plugin stops loading as a result, its hooks stop with it. The switch that causes this is the one for plugins and skills, located under Policy in Organization settings.